Responses from the Claude Tag API (beta, limited to Claude Enterprise organizations) aren't guaranteed to describe Claude's real behavior in a Slack channel that is shared across workspaces in an Enterprise Grid. Claude might use only the organization's Slack defaults in that channel, whatever the response says. Slack defaults are the organization-wide values set in claude.ai. Claude can also be on in the channel because it's turned on for the same channel under another workspace.